A developer building a trip-planning assistant has written a loop that checks whether Claude asked for a flight lookup, runs the function, appends the result to the conversation and calls the API again. Half of her bugs live in that plumbing: a dropped result here, an uncaught exception there.

The tool runner, a beta helper in the Claude SDKs, replaces that code. It takes over the agentic loop, meaning the repeated cycle in which Claude requests a tool, the application runs it and the result goes back to Claude. The runner also supplies error wrapping and type safety automatically. She defines her flight lookup with the SDK's tool helpers and hands it to the runner, and she no longer manages tool calls, tool results or conversation state by hand.